**Tags in `group_by[]`**

`group_by[]` on the Claude API's beta endpoint `GET /v1/organizations/analytics/usage` takes tags in addition to its 5 dimensions. They are written `tags.claude_project[<key>]` for claude.ai Project tags, or `tags.claude_apps[<key>]`. Up to 5 tags are allowed, a limit the two kinds share, and tags don't count toward the 5 dimensions. With `time_bucket_width` set to "1h" or "1m", only 1 tag is accepted. A parent organization's API key, or an organization that can't use these tags, gets a 400.

```
group_by[]=model&group_by[]=tags.claude_project[cost_code]
```